**Q: What did Warp say it would build next? I'm curious whether agents will remember anything between tasks.**

In Anthropic's Warp case study, Warp said its next focus was expanding support for teams that use multiple agent harnesses, such as Claude Code and Warp's own, with cross-agent memory. The team planned to add a persistent memory layer to its cloud platform so that agents don't start every task from scratch. This was described as a plan, not a shipped feature. Suraj Gupta, Warp's Engineering Lead for Agent Quality, said, "We want it to be multi-harness," and described the aim this way: "Whether you're using Claude Code, our own harness, or another agent platform, your memories carry forward."